You might list a Claude workspace's batch limits, see a value of 500000 for enqueued requests, and want to lower it. The Rate Limits API won't take that change: `enqueued_batch_requests` can be returned by the list endpoints, but sending it to Set Workspace Rate Limits gives a 400 error. What a workspace can override on its `batch` group is the request rate, through `requests_per_minute` and nothing else.